Taking a person out of a Claude Enterprise organization also frees any purchased seat they held, returning it to the organization's pool. With an Enterprise Admin API key scoped to `write:members`, a script can do this and receives a confirmation object carrying the member's ID:

```json
{
  "type": "user_deleted",
  "id": "user_01AbCdEfGhIjKlMnOpQrSt"
}
```

That response comes from the Admin API endpoint `DELETE /v1/organizations/users/{user_id}`, which Python SDK code calls with the `remove` method:

```python
client = anthropic.Anthropic()

client.organization.users.remove("user_01AbCdEfGhIjKlMnOpQrSt")
```